# Reading Connection Failures in the Zoom Plugin's RTMS Bot: A Diagnostic Guide

The RTMS (Real-Time Media Streams) bot example in the Zoom plugin (`partner-built/zoom-plugin`) uses a signaling WebSocket for its handshake and a media WebSocket for meeting streams. Each failure message points to a particular stage of the code.

**"Signaling connection timeout".** The function `connectSignalingSocket` received no handshake response before `config.connection_timeout_ms` ran out, so it closed the socket and rejected:

```javascript
const timeoutId = setTimeout(() => {
    ws.close();
    reject(new Error('Signaling connection timeout'));
}, config.connection_timeout_ms);
```

**"Handshake failed:" plus an error.** A `handshake_response` message did arrive, but its `status` was something other than `'success'`. The bot closed the socket, and the text after the colon is `msg.error`. For comparison with an implementation, the signature that the example sends is a hex HMAC-SHA256 digest over `${timestamp}:${sessionKey}`, with `timestamp` taken from `Date.now()` and `WEBHOOK_SECRET_TOKEN` as the key:

```javascript
crypto.createHmac('sha256', WEBHOOK_SECRET_TOKEN).update(message).digest('hex')
```

**"Connection closed:" plus a code and reason.** The signaling socket fired its `close` event, which cancels the timeout timer and rejects the attempt with those two values. An `error` event likewise cancels the timer and rejects, passing along the error itself.

**A close with code 1000 and the reason "Keep-alive timeout".** This one comes from the keep-alive code, which pings the media socket and records each pong reply. A check that runs every 1000 ms found that the gap since the last pong was longer than `config.keepalive_timeout_ms`. It cleared both the ping timer and its own timer, then called `ws.close(1000, 'Keep-alive timeout')`. Those two intervals are also cleared on any `close` event of that socket.